An infrastructure engineer for a solar-panel quoting tool owns a storage bucket that receives safety records from a Claude Platform workspace. She has sketched a small job that would sweep the bucket and encrypt new arrivals with the company's key after they land.

Claude Platform can apply the key earlier than that. Her workspace uses Enterprise Frontier Safeguards (EFS), a zero data retention setup in beta, in which the workspace's Sealed Safety Data is written to storage that the customer owns. An EFS workspace accepts a customer-managed encryption key (CMEK). With the key attached, Anthropic encrypts the Sealed Safety Data under that key before writing it to the bucket, so the data arrives already encrypted. She attaches the key by following "Attach a customer-managed key" in the EFS guide.